Someone building an admin dashboard for a marketing agency wants a panel showing when scripts pull the files of plugins that individual employees own. For a Claude Enterprise organization, the Compliance API Activity Feed is the place to look. When the archive of a member-owned plugin is downloaded through the Plugins API (`GET /v1/organizations/plugins/{plugin_id}/versions/{version}/content`), the feed can record a `claude_plugin_archive_accessed` event.

The event identifies the key that made the request (as `api_actor`), the plugin and its marketplace, the version, and the owning member. All of them appear by ID and the event carries no names, so a panel that displays names must get them elsewhere. Each repeated download can add another event, which means several events may refer to one version. Recording is not guaranteed, so the panel may miss some downloads.